After two acquisitions, Henrik's group runs several enterprise resource planning systems (ERPs) plus a handful of smaller finance applications. As the finance systems manager, he has been asked to bring AI into operations, and he doubts it will work while the numbers sit in disconnected places.

BlackLine's Claude Marketplace listing addresses this under the capability "Unify financial data." According to the listing, BlackLine connects financial information across ERPs, applications and systems. The stated aim is to establish a consistent foundation for AI-powered financial operations.

That ordering matches Henrik's concern: in BlackLine's description, the information is connected so that AI-powered operations have something consistent to stand on. His situation, with multiple ERPs and separate applications, is the kind of spread that the BlackLine listing names. The description is the vendor's claim, and BlackLine itself is an agentic finance and accounting platform powered by Claude.